A long-lived API key has to be stored, has to be rotated, and can leak. For the Claude API, an organization can avoid all three problems by having its workloads authenticate with short-lived OIDC tokens from the identity provider it already runs, so that no such key is involved. The Anthropic feature that makes this possible is called Workload Identity Federation.